**Empty model picker after signing in**

*Sign-in to Claude Desktop works fine with my Claude for Government work account, but there are no models to choose from. What now?*

Ask your organization's owner to check your access. In Claude Desktop connected to Claude for Government, the model picker on the home screen lists the models that your organization gives you. If you can sign in successfully and still find that list empty, the owner is the person to contact, so tell them that sign-in succeeds but the picker shows nothing.